Qodo Skills is a plugin that lets developers using Claude Code fetch and enforce coding rules from the Qodo platform. Those rules are scoped hierarchically across three levels: organization, repository, and path. A rule's scope says where it applies, which is separate from its severity, the label (ERROR, WARNING, or RECOMMENDATION) that says whether the rule is mandatory, recommended, or optional.